**A colleague told me pasting plain URLs into the earnings report isn't allowed under the earnings-analysis skill. True?**

Your colleague is right. The earnings-analysis skill in Anthropic's anthropics/financial-services repository requires every URL in the earnings update report to be a clickable hyperlink, with no raw URLs displayed. The links must also be tested, meaning Ctrl+Click opens the correct page. Specific targets are named too: SEC filings link to the EDGAR viewer, the earnings release, transcript and presentation are each hyperlinked, and prior guidance links to the prior quarter's materials. These rules are part of the citation checks, which the quality checklist marks as mandatory.